Some screenplay drafts end mid-scene, and Yusuf wants his Python writing tool to log why each streamed reply from Claude Opus 5.6 ended. He inspects the very last event of the stream, expecting the explanation there.

He is looking at the wrong event. In a Claude API stream, `stop_reason` is delivered in `message_delta`, the event for message-level updates, which also contains usage. The closing event, `message_stop`, fires once at the end and signals that the message is complete. A handler working on events should therefore watch `message_delta` for the reason and treat `message_stop` as the finish signal.

With the Python SDK's `messages.stream()` helper, he can also read the value from the assembled message:

```python
with client.messages.stream(
    model="claude-opus-5-6",
    max_tokens=64000,
    messages=[{"role": "user", "content": "Write act two"}]
) as stream:
    response = stream.get_final_message()

print(response.stop_reason)
```